**Q: I'm new to TRES and about to export our unknown counterparties through Claude Code. I'm assuming the Contacts sheet comes back with names and tags already guessed for me, right?**

No, those two columns arrive empty. In the "Contacts" tab that the TRES Finance plugin's `tres-export-3rd-party-contacts` skill produces, Contact Name and Contact Tag are left blank for the user to fill in. Only Contact Address is populated, and it holds the address identifier in its original casing. The rows are sorted by total fiat volume, highest first, which is the same order used in the workbook's other tab, "Address details". An address therefore sits in the same position in both tabs, so you can check its activity while labeling it.